**What should I run before paying to replay 300 captured Claude Haiku 5.5 conversations?**

Start with the free pass on the token-counting endpoint:

```text
python3 shared/preserved-thinking-migration/drop_block_probe.py captures/ --yes --count-tokens --mode error
```

Claude Haiku 5.5 has preserved thinking: a replayed `thinking` block is valid only if the system prompt, tools and earlier messages match what produced it. This command sends your captures to `/v1/messages/count_tokens`, which applies that same check, costs nothing and samples nothing. In `error` mode, every 400 marks a break. You learn whether anything is broken and where before spending on a billed `/v1/messages` replay. The paid replay is still how you count dropped blocks, since the counting endpoint returns no `input_transformations`.